After buying a competitor, the owner of a metal fabrication business faces a new plant to reconcile with her own and a production schedule still kept on paper. She expects any software fix to take months.

A comparable story appears in Lina Ochman's September 10, 2026 article about Anthropic's Claude SMB Tour. Mike Teso owns Liberty Trailers, a three-plant trailer manufacturer in Indiana. According to Ochman, he built a reconciliation tool for a newly acquired factory in about 15 minutes. His IT director, who had spent years saying he did not need AI, replaced paper production schedules with live dashboards in days rather than months. Ochman, Anthropic's Head of U.S. SMB, offered Teso as an example of owners with no software background using AI to build tools for their specific pain points.